A developer who has just inherited a large codebase wants to know which outside tools Claude Code could be connected to for this particular project. The Claude Code Setup plugin, at `plugins/claude-code-setup` in the GitHub repository anthropics/claude-plugins-official, is built for that question. It contains the claude-automation-recommender skill, whose reference file `references/mcp-servers.md` lists common MCP servers to recommend. MCP stands for Model Context Protocol, and MCP servers extend Claude's capabilities by connecting it to external tools and services. The list covers common servers only, so the file tells Claude to use web search to find servers specific to the codebase's own services and integrations. The developer can start with a prompt from the plugin's README:

```
"recommend automations for this project"
```

The skill is read-only: it analyzes the project and does not modify files.